CLAUDE.md is a file that serves as persistent memory and instructions for a Claude Agent SDK agent. The Claude Cookbook tutorial "The chief of staff agent" (September 12, 2025) explains that when the file is present in the project directory, Claude Code reads it automatically and incorporates its context as the agent is initialized. The tutorial's Python example points `cwd` at that directory and passes `setting_sources=["project"]`.